A new OAuth app for the signing in with Claude beta admits only its test users. Opening it to any Claude user requires publishing the app, which sends it for review. The next setup step, submitting the MCP connector's sign-in option, waits for the result. The app status that signals it's time to move on is **Active**.